**The estimate suggested a cheaper way to make the part. I'd expect those ideas to be passed along on the quote as options for the customer. Are they?**

They are not. In the geometry estimate contract of the claude-for-manufacturing plugin, such ideas go in the optional `cost_down_proposals` list, where each entry has `idea`, `why` and `what_it_would_change`. The list is internal only: it never appears on the customer quote and is never offered to the customer. A cheaper method is an idea for the estimator. Proposing a design change back to the customer is a different workflow with its own gate, and the contract states that this workflow is not built.